Server-side fallback, where the Claude API retries a refused request on another model, is the better choice over client-side fallback whenever it is available. It needs one request, while client-side fallback, the beta SDK middleware that retries from inside the SDK, needs two. A third route is writing the retry by hand with fallback credit, which keeps a cached conversation from being billed as a second cache write. That route is for developers who call the API over HTTP or need custom logic.